The key `limits.model_call_timeout` sets the total running time allowed for one model call on a self-hosted Claude Managed Agents server. Its default is `20m`, its environment variable is `CMA_LIMITS__MODEL_CALL_TIMEOUT`, and retries use up the same allowance. Once the time passes, the server cancels the call. The related key `limits.stream_idle_timeout` (`CMA_LIMITS__STREAM_IDLE_TIMEOUT`, default `5m`) measures silence: when the response delivers nothing for that long, the server abandons that one attempt.